Telling a model "make it clean and minimal" or "don't use cream" looks like a simple way to escape a repeated visual style. On Claude Opus 4.8, the usual result is one fixed palette swapped for another, because its cream-and-serif house style is a persistent default. Developers have two dependable routes around it. One is a concrete spec for the alternative, and the other is asking for proposed options ahead of implementation.